# How to Start Onboarding with `/legal-clinic:ramp`

These steps are for a law student joining a clinic that uses the legal-clinic plugin from Anthropic's anthropics/claude-for-legal repository. The plugin's `ramp` skill handles semester onboarding.

**1. Confirm that you are the right user.** The skill is written for students. A professor has a different job, which is to set up the clinic by running `/legal-clinic:cold-start-interview`.

**2. Run the command.** The skill is meant for the start of each semester, or for when a new clinic student says "onboard me", "I'm new to the clinic" or "getting started".

```
/legal-clinic:ramp
```

**3. Expect a setup check.** The skill loads its context from this file:

```
~/.claude/plugins/config/claude-for-legal/legal-clinic/CLAUDE.md
```

The file holds the clinic profile, practice areas, jurisdiction, handbook path, supervision style and practice-area templates. When it is missing or still contains placeholders, the skill directs Claude to say that the clinic hasn't been set up yet and that you should ask the supervising professor to run `/cold-start-interview` first.

**4. Set aside about twenty minutes.** You can pause at any point. The walkthrough starts with clinic context drawn from the handbook (Part 1, 5 minutes), moves to the commands (Part 2, 5 minutes), continues with practice exercises (Part 3, 8-10 minutes) and finishes with verification habits.

**5. Generate the reference card.** Adding the `--card` flag produces a one-page reference card.

```
/legal-clinic:ramp --card
```